Image omission in the MCP connector (beta), which links the Claude Messages API to remote Model Context Protocol (MCP) servers, has two kinds of documented cause. Four are certain: no `mcp-client-2026-11-21` header, a tool error, Claude Mythos Preview or a Claude 4.7 or earlier model, and a Microsoft Foundry deployment hosted on Azure. The others, such as an animated image or tool result clearing, are examples of cases where omission is possible, and that list is not exhaustive. The header alone therefore guarantees nothing, and code should inspect each block's `type` before treating it as an image.